**Passing user-configured values to Claude Code plugin commands**

A plugin author who needs a user-configured value in a hook has two routes: write the hook in exec form with an `args` array, or reference `$CLAUDE_PLUGIN_OPTION_<KEY>`. For a monitor or an MCP headersHelper, the script itself should fetch the value, either from the server's `env` block or from a config file. These routes were prescribed when Claude Code 2.1.207 (July 11, 2026) fixed a shell-injection problem by refusing shell-form commands that contain `${user_config.*}`.